**Is there a sensible debugging checklist for programmatic tool calling? Our integration behaves oddly and I don't know where to look.**

Work through four checks. They apply to programmatic tool calling on the Claude API, where Claude calls your tools from code in a code execution container (tool version `code_execution_20260120` or later).

1. Record every tool call and its result in your logs, which lets you follow the flow.
2. Read the `caller` field on a call to confirm that it was made programmatically.
3. Watch the container IDs to verify that containers are being reused as you intended.
4. Exercise each tool by itself before you enable programmatic calling for it.

If you skipped the fourth step during setup, go back and do it now.